At a logistics company, cloud administrator Diego reaches Claude through Google Cloud (Anthropic managed). He wants to pull up one Workspace's record from a terminal where he already works with the `gcloud` command-line tool.

The Get Workspace endpoint is available there under `claude.googleapis.com`. The URL names his Google Cloud project, uses the `global` location, and appends the usual `/v1/organizations/workspaces/` path after `claudeOrganization/invoke`. Authentication is a bearer token that `gcloud` prints from application-default credentials:

```bash
curl https://claude.googleapis.com/v1/projects/$ANTHROPIC_GOOGLE_CLOUD_PROJECT/locations/global/claudeOrganization/invoke/v1/organizations/workspaces/$WORKSPACE_ID \
    -H 'anthropic-version: 2026-10-21' \
    -H "Authorization: Bearer $(gcloud auth application-default print-access-token)"
```

Diego sets `ANTHROPIC_GOOGLE_CLOUD_PROJECT` to his project and `WORKSPACE_ID` to the Workspace's ID before running it.